Sorting its account list, the maker of a slide-deck and speechwriting assistant finds that some subscribers don't qualify for the Enterprise Frontier Safeguards (EFS) option it is about to introduce. The developer starts drafting a notice to close those accounts.

That notice isn't needed. The assistant is a promptable offering on Claude Platform: end customers (the maker's own customers) instruct Claude in their own words and get open-ended output. Each end customer of such an offering has to be eligible when first served with EFS, and the same goes for zero data retention (ZDR), which applies on certain models. End customers who aren't eligible can still be served, with standard data retention and human review, as described in [Covered models](https://support.claude.com/en/articles/15425695-covered-models). The developer can keep those subscribers on that basis and reserve EFS or ZDR for the eligible ones.